A weekly report that flags every metric moving more than 10% week over week is one of Anthropic's illustrations of a repeating Claude task. Each Monday, in a demo run on "Opus High," web, ad and channel figures come from Amplitude and Google BigQuery, and the results go into a seven-slide Microsoft PowerPoint deck that the user reviews before it goes out. A second repeating example updates an action-item list after each of that week's meetings. On the Claude product overview page, such recurring demo tasks carry the label "Now standing."